**Q: My terminal app's approval prompt highlights "Yes" so people can just hit Enter. I noticed `defaultToNo: true` on some requests from the TypeScript Agent SDK. Do I need to change anything?**

You do, for those requests. `defaultToNo` is an optional boolean that the Claude Agent SDK for TypeScript passes to your `canUseTool` permission callback, starting with Agent SDK v0.3.268. When it is `true`, a single stray keystroke must not approve the request. Your prompt should then:

- open on its decline option
- not pre-select approve
- offer no one-key approve shortcut

A highlighted "Yes" that Enter accepts breaks this, so put the initial selection on decline whenever `options.defaultToNo` is `true`.